Claude Platform on AWS has threshold compaction, which automatically summarizes older context, in beta on both the Messages API and Managed Agents. Both APIs support Claude Fable 5.2, 5.1 and 5; Claude Opus 5.6, 5.5, 5, 4.8, 4.7 and 4.6; Claude Sonnet 5.6, 5.5, 5 and 4.6; and Claude Haiku 5.5. Managed Agents adds Claude Haiku 4.5. No Claude Mythos model is listed for the feature on this platform.